A paraplanner's firm uses one portfolio system, which finds households and runs reports but never hands back a structured list of what a client owns. She asks for a rebalance review and gets a request instead of a document.

That is what the portfolio-rebalance-review skill in Anthropic's Claude for Financial Advisors plugin prescribes when no connected system can return holdings. In one turn, Claude names what it needs: each holding with quantity, market value and cost basis, plus each account's registration. It offers a search of the firm's document store, then an upload (a CSV or PDF export, a custodian statement) or a paste, and writes no review until the holdings arrive.

Among missing sources, this is the skill's one exception to carrying on with a best pass, because drift, wash-sale coordination, the draft plan and the memo all depend on holdings.